Old and new CA certificates can overlap on one MCP tunnel, up to a maximum of two active at a time, so traffic never has to stop during a rotation. With MCP tunnels on Claude Platform (research preview), the order is to add the replacement while its predecessor is still active, roll out your proxy on the new key pair, and check that traffic is passing. Only then click **Revoke** on the predecessor's row in the Claude Console. It stays in the certificate list afterward, marked **Revoked**.